**Does claude.ai handle long conversations the same way the Claude API does? I'm prototyping in the chat app before I build.**

Not necessarily. Chat interfaces such as claude.ai can also manage the context window on a rolling "first in, first out" basis, meaning the oldest content is the first to leave. Standard Claude API requests behave differently: each user message and assistant response accumulates, and earlier turns are preserved completely, so the conversation keeps growing toward the context window limit. Don't assume that the rolling behavior carries over to your integration. For long-running conversations on the API, server-side compaction is the primary way to manage context.